**From a local server to an extension colleagues can install**

A developer who wants coworkers to run a custom local tool in the Claude desktop app begins by writing a Model Context Protocol (MCP) server. That server then gets packaged, tried out locally, and deployed to the organization once testing is done. The result is called a desktop extension, and the packaging step between building and local testing uses MCPB (MCP Bundles), documented in the GitHub repository at github.com/modelcontextprotocol/mcpb.